Code Review, the Claude Code feature that sends a team of agents to each pull request to find, verify and rank bugs, is generally available for Team and Enterprise plans. Anthropic introduced it on March 9, 2026, and its announcement carries an update that reads: "Code Review is now generally available."